Cognition, maker of the AI software engineer Devin, trusts its own engineers over any benchmark score. The company has watched models ace a benchmark and then fall apart once its engineers tried to use them. "We've been burned like this a bunch of times," said Silas Alberti, its SVP of Research. So Cognition's highest-taste developers put each new model through a real day of work, and the bar is whether they would actually keep the code. Alberti's summary is "we trust no eval."